Kenji is building an integration for a booking service. His users are non-technical, they reach their AI assistant through a web browser, and each request has to be processed on his company's servers after the user signs in. He is unsure whether to ship something people install or something he hosts.

Hosting a remote MCP (Model Context Protocol) server suits all three conditions. Remote servers run on the internet and are reachable from any MCP client with an internet connection, whereas local servers must be installed and configured on each device. That makes remote servers ideal for web-based AI applications, for integrations that emphasize ease of use, and for services that need server-side processing or authentication. Kenji gives users his server's URL, and those on Claude add it as a Custom Connector.